After a Workspace is created through the Claude API, its identifier is in the `id` field of the 200 response, in a form such as `wrkspc_01AbCdEfGhJkLmNpQrStUvWx`. The same response holds the timestamps `created_at` and `archived_at`, the encryption-related `compartment_id` and `external_key_id`, the `data_residency` configuration, and `name`, `display_color`, `tags` and `user_profile_id`. Marked by `type: "workspace"`, this is the Workspace object that Create Workspace (`POST /v1/organizations/workspaces`) sends back.